An engineer writing a debugging bot wants two things from one request: short status notes from Claude as it reads files, and the option to slip in a temporary "say what you're doing" instruction when it falls silent. She is unsure what the request must contain.

Anthropic's Python example for reminding a quiet agent makes this call on every loop step:

```python
response = client.beta.messages.create(
    model="claude-opus-5-6",
    max_tokens=16000,
    betas=[
        "thinking-display-updates-2026-08-18",
        "mid-conversation-system-clear-at-2026-08-21",
    ],
    tools=tools,
    messages=messages,
    thinking={"type": "adaptive", "display": "updates"},
)
```

Here `tools` is the list of tool definitions and `messages` is the conversation so far. Two betas are listed together. The pattern combines progress updates, which are `thinking` blocks that carry text under `"display": "updates"`, with turn-scoped system messages, which are instructions with a `clear_at` field that last until the next user message. Both capabilities go through the beta endpoint of the Claude API's Python SDK.